A finance analyst at a publisher, Rahul, notices something odd in a usage report. The company sent the same manuscripts as before, yet the counted volume rose by nearly a third after engineers moved from Claude Sonnet 4.6 to the newer model. He suspects a logging mistake.

A change in the model accounts for a rise of that size. Claude Sonnet 5 uses a new tokenizer, the component that splits text into the tokens that the model counts. Anthropic notes, for those migrating from Sonnet 4.6, that it produces about 30% more tokens for the same text. A passage that came to 100,000 tokens before would come to roughly 130,000 with Sonnet 5. The figure is approximate. Since Sonnet 5 is priced per million tokens, Rahul should redo any estimates built on the old counts.